**The fallback model refused too. Is my retry chain finished? And why was nothing credited earlier?**

*Two puzzles with Claude's fallback credit beta. An uncached request was refused midway and gave me a token, yet redeeming it saved nothing. On another request, the retry was refused as well.*

Both match how the beta works. A refusal can carry a token because the request read tokens from the cache or because it produced output that another model can continue. When partial output is the only basis, the token lets the retry continue the response and credits nothing, which explains your first case.

In the second case, the chain may go on. A retry that is refused can return a new token, so check `stop_details.fallback_credit_token` on that response as well. A new token isn't guaranteed.